**Q: Our older Claude Code install prints `MCP server "<name>" requires re-authorization (token expired)`. That always means an expired token, correct?**

No. Before Claude Code v2.1.273, that single message covered four different MCP failures: an expired sign-in, a rejected credential from a `headersHelper` script, a rejected static `Authorization` header, and an HTTP 403 `insufficient_scope` refusal, where the server asks you to authorize a scope. On those versions the text can't tell you which one occurred.

From v2.1.273 the sign-in, helper and header cases have separate messages. The scope case took one more step: in v2.1.273, before v2.1.274, it showed the `needs you to sign in again` message. From v2.1.274 it reads `needs additional permissions` and names the scope.